Someone who runs several `-legal` plugins from Anthropic's claude-for-legal repository does not have to re-enter the same company context in each one. The README of the Litigation Counsel Plugin (litigation-legal) says that this context can be copied across. The part to copy is easy to find, because convention places it at the top of the plugin's `CLAUDE.md` practice profile, under this heading:

```
## Company profile
```